**The order of steps in `agentpolicy stop`**

`agentpolicy stop`, the kill switch of the openshell-policy reference in anthropics/claude-quickstarts, begins by writing the stop to the ledger. From that point the dispatcher hook refuses each session the stop covers, and the reviewer, which rules on proposed network rules, makes no decisions for them. Next, every covered NVIDIA OpenShell sandbox that is running has its network rules replaced with none and is stopped, which ends the worker and all of its tools. Each covered session also receives `user.interrupt` to end its turn. The README reports that in testing the network rules needed about eight seconds to take effect.